**Why a start script for a Claude Code self-hosted runner exits on a write**

A shell script using `set -e` can exit on an ordinary write after it launches a Claude Code self-hosted runner or orchestrator (public beta, Team and Enterprise plans). The launched process, such as `claude self-hosted-runner`, puts the stdout or stderr pipe or socket that both share into non-blocking mode. A write by the script to a full pipe then returns an error where it would otherwise have waited for room. The message the script prints contains `Resource temporarily unavailable`.